**Q: How can I check what my MCP prompt really sends to Claude before I ship it? I'm worried my variables aren't landing where I think they are.**

Run it through the MCP Inspector, a tool for testing Model Context Protocol (MCP) prompts ahead of deployment. The Inspector displays the exact messages that Claude will receive, and that view includes how each variable has been interpolated into your template. If your prompt takes a document ID as an argument, for example, you can see where the ID ends up in the final text. Reviewing that output lets you confirm the prompt looks correct before any users start depending on it.